**Tempted to write a quick HTML viewer for eval cases?**

Dropping logged user messages into a homemade HTML template looks like a fast way to review a Claude app's eval inputs, but any markup in those messages goes in with them. Text from transcripts, tickets and logs is untrusted, and a `<script>` tag hidden in a ticket may execute in the browser of whoever opens the page. Staying in markdown avoids the risk. For an HTML view of cases that already have the results row shape, escaping, sanitizing and sandboxing are handled by `report.html` from the eval report builder.